**Q: Some Claude system card links have `/document/` in them and some don't. Which are which? Is it everything from 5.5 up?**

Version number alone doesn't predict it. Four system card URLs carry a `/document/` segment after www.anthropic.com:

- https://www.anthropic.com/document/claude-opus-5-6-sonnet-5-6-system-card (Claude Opus 5.6 and Sonnet 5.6)
- https://www.anthropic.com/document/claude-fable-5-2-mythos-5-2-system-card (Claude Fable 5.2 and Mythos 5.2)
- https://www.anthropic.com/document/claude-haiku-5-5-system-card (Claude Haiku 5.5)
- https://www.anthropic.com/document/claude-sonnet-5-5-system-card (Claude Sonnet 5.5)

Two cases defeat a "5.5 and up" rule. The Claude Opus 5.5 System Card has no such segment and is at https://www.anthropic.com/claude-opus-5-5-system-card, and the Fable and Mythos 5.2 card has the segment despite its lower number. Store the exact URLs if you generate links in code.